When a request to create or edit persistent agent memory in Claude Managed Agents comes back with status `400`, count the beta headers. On the Claude API, Claude Platform on AWS and Claude Models on Google Cloud (Anthropic managed), a memory store call is rejected when it carries both `managed-agents-2026-04-01` and the memory header. The fix is a swap: drop the first and keep `agent-memory-2026-07-22` alone. On Amazon Bedrock the right choice is the reverse, `managed-agents-2026-04-01` without `agent-memory-2026-07-22`.